# Design note: exposing one undiscovered gateway model in Claude Code

**Context.** Our developers reach models through an LLM gateway. With `CLAUDE_CODE_ENABLE_GATEWAY_MODEL_DISCOVERY=1` set, Claude Code populates its `/model` picker from the gateway's `/v1/models` endpoint. One Opus deployment, `my-gateway/claude-opus-5-5`, isn't returned by discovery. We also restrict models with the `availableModels` allowlist.

**Decision.** Add the missing deployment with `ANTHROPIC_CUSTOM_MODEL_OPTION`. On a gateway, this variable is needed only when discovery is disabled or misses the wanted model, and the second case is ours.

```bash
export ANTHROPIC_CUSTOM_MODEL_OPTION="my-gateway/claude-opus-5-5"
export ANTHROPIC_CUSTOM_MODEL_OPTION_NAME="Opus via Gateway"
export ANTHROPIC_CUSTOM_MODEL_OPTION_DESCRIPTION="Custom deployment routed through the internal LLM gateway"
```

**Alternative considered.** The `modelPicker` setting lists several models in a chosen order under chosen labels. We have one ID to add, and the variable adds exactly one entry without replacing the built-in aliases. We would move to `modelPicker` if more deployments needed listing.

**Consequences.**

- The new entry is placed after the built-in entries, and any `modelPicker` rows appended later will follow it.
- Environment variables are read when Claude Code starts, so the exports must run before `claude` launches. Open sessions need a restart.
- The custom ID has to be added to `availableModels`. Otherwise Claude Code removes the entry from the picker and rejects `--model` with that ID.
- The ID embeds a family name, so it counts as a specific entry for that family and disables the family's wildcard. The allowlist must therefore also name each version that developers should still be able to select.